To save effort, the developer of a concert-setlist recap tool reused the identity token that the service already requests for an internal storage system. The Claude API login needs a token meant for Anthropic.

With Workload Identity Federation, a JWT-SVID from Idira Secure Workload Access (a short-lived token carrying the workload's SPIFFE ID) should have `aud` containing `https://api.anthropic.com`, and `iss` equal to the issuer URL registered with Anthropic. When `aud` doesn't match, the fix is to request the JWT-SVID with the Anthropic audience. In Python with the `spiffe` library and `SPIFFE_ENDPOINT_SOCKET` set:

```python
from spiffe import JwtSource

jwt_source = JwtSource()
svid = jwt_source.fetch_svid(audience={"https://api.anthropic.com"})
```

The request should name only that audience. If the token also lists another service's audience, that service could present it to Anthropic.